**Q: I'm finished with a side project and want Claude Code to forget it completely. Do I have to hunt down its files by hand?**

No. Claude Code 2.1.126 (May 1, 2026) added a command for this:

```bash
claude project purge [path]
```

It deletes all the state that Claude Code keeps for a project: the transcripts, the tasks, the file history and the project's config entry. The release shipped it with four flags: `--dry-run`, `-y/--yes`, `-i/--interactive` and `--all`. An invocation with a flag and a path looks like this:

```bash
claude project purge --dry-run ./side-project
```

Run `claude --version` to check that your installation is 2.1.126 or later.